**The Worker's `fetch` handler**

The `fetch(request, env, ctx)` handler on the Worker's default export is the entry point in the Cloudflare Workers MCP (Model Context Protocol) scaffold from Anthropic's `build-mcp-server` skill. It reads the request path. Requests for `/mcp` are passed to `MyMCP`, the scaffold's server class, and anything else gets a 404 with the text "Not found".

```typescript
export default {
  fetch(request: Request, env: Env, ctx: ExecutionContext) {
    const url = new URL(request.url);
    if (url.pathname === "/mcp") {
      return MyMCP.serve("/mcp").fetch(request, env, ctx);
    }
    return new Response("Not found", { status: 404 });
  },
};
```